A school administrator named Peter checks on Claude during a long timetable task and hopes to see which step it has reached. The reply is shorter than he expected.

He used the Claude Tag command `@Claude !status`, which returns a note only he can see. The note opens with a heading that says whether it covers this thread, this channel, or this DM, then gives Claude's status there:

```text
Claude in this thread
I'm still working in this thread (started 6m ago).
• Muted: no (mute with `!mute`)
```

In this example Peter learns that Claude is still working, that it started six minutes ago, and that the thread isn't muted. The note doesn't quote the conversation or say what Claude is working on, so it won't show his timetable step.